"Two results, side by side" is how a measured latency search on a Claude API workload ends. The fastest eligible configuration on the chosen wait is picked twice: once among those costing no more per task than the baseline (the current setup), and once among all eligible ones. Eligible means clearing the quality bar, holding any limit on a second wait and staying within the cost limit per task. The first result shows what the changes give with no money added, while the gap between the two is what the extra dollars buy.